**Q: My paging loop for Claude Tag Slack channels stops when a page has fewer items than `limit`. That's the standard end-of-list check, so why am I missing channels?**

That check is wrong for this API. In the Claude Tag API (beta, Claude Enterprise organizations only), a page of channels can hold fewer channels than the limit and still have more pages after it. It can even hold no channels at all and still carry a cursor.

Base your loop on the cursor and ignore the item count. If `next_page` has a value, send it unchanged as `page` and fetch again. Stop only when a response has `"next_page": null`. The SDK's auto-paginating iterator requests further pages for you if you'd rather not write the loop.